When a row in a seller's attendee list holds only a name, with no email, LinkedIn URL or domain, Claude is supposed to report that row and is forbidden to guess an email or domain from the name. Every other row gets a single identifier, picked from those three kinds. These rules make up the opening step of List Mode, the list-qualifying procedure in the prospect skill of the Common Room plugin.